After upgrading `@anthropic-ai/sdk` to 1.0.0, the first version to use Claude API version `2026-10-21`, the developer of a recipe-planning agent finds that the build fails. TypeScript reports an unknown property here:

```typescript
const runner = client.beta.messages.toolRunner({
  // ...
  compactionControl: { enabled: true, contextTokenThreshold: 100_000 }
});
```

The `compactionControl` option made the client summarize a long conversation through an additional request. It is no longer part of the tool runner's parameters type, and the `@anthropic-ai/sdk/lib/tools/CompactionControl` module is gone too, so any import from it has to be deleted. The option was already dead before this release: it stopped working in v0.129.0, where passing it threw an `AnthropicError`.

The developer removes the option and switches to server-side compaction, in which the API does the summarizing. It is enabled with `betas: ["compact-2026-01-12"]` and a `compact_20260112` edit in `context_management`.